Someone researching a nonprofit, hunting for grants, or analyzing the philanthropic sector can give Claude a dedicated data source for that work. That source covers 1.9M+ nonprofits and foundations, and it comes with expert knowledge resources and a taxonomy called the Philanthropy Classification System. Claude gets this access from the Candid connector, an integration built on Claude's support for remote connectors. Paid Claude plan users can turn it on. The connector is a beta release in which core functionality is available.